Two empty files, `.bashrc` and `.gitconfig`, have turned up in Amara's project folder on WSL2. She never created them, they were named when she tried to open a pull request, and she is about to delete them.

She should hold off. On Linux and WSL2, the Claude Code sandbox keeps empty files in the checkout while a sandboxed command runs, and a message from `/ship` (the command that opens a pull request) can name them. The sandbox needs the files until the command ends, so they must not be stashed, committed, or deleted before then.

Amara can stop the command, for example from `/tasks`, or wait for it to end, and the sandbox removes the files. Only if they stay after every sandboxed command has ended does she remove the leftovers herself. She then runs `/ship` again with the same arguments.